An AI agent system should be as technically complex as its business value warrants, and building the most sophisticated architecture possible is the wrong goal. Anthropic presents this alignment of complexity with value as a requirement for implementing agents successfully. The position appears in "Looking forward: the future of building AI agents," the fourth and final chapter of Anthropic's guide "Building effective AI agents."